What should a developer hand the product owner of a restaurant-reservation assistant after two weeks of speed tests on the Claude API? His draft names a single winner and quotes the fastest timing it ever recorded.

The measured latency search ends with two results instead. One is the best setup at no more than today's cost. The other is the best setup within the cost limit per task, the ceiling agreed when the plan was made. Both results are then re-run in a fresh pass, which runs them over the same tasks, interleaved, with the current setup alongside as the baseline.

The numbers from that fresh pass are the ones reported, so the developer replaces the timing in his draft with them. The product owner sees both options and makes the decision. The final re-run is held back when the plan is priced near the start of the search.